**Models with a 1M context window by default on Microsoft Foundry**

A 1M token context window is the default in Claude Code on Microsoft Foundry for Opus 4.7 and later, Sonnet 5 and later, Haiku 5.5, and the Fable models. Provided Claude Code can tell from the deployment name which of these models it serves, nothing has to be added to that name. Versions earlier than v2.1.287 behaved differently for Fable models and Opus 4.7 and later: their default window was 200K unless the deployment name ended in the suffix `[1m]`.